A site reliability engineer listed several folders that Claude's shell commands should never write to, saved the configuration in the admin console, and then watched a test command write to one of them.

Sandbox settings in the JSON on the Enterprise Admin Console's **Claude Code** page apply only when the sandbox is on, and the JSON can't turn it on. Three things can: the **Allowed egress hosts** field on the **Capabilities** page, the computer's managed settings, or a developer's own settings. **Allowed egress hosts** puts Bash commands in the sandbox on macOS, Linux, and WSL2, though not on native Windows, and a list with a `*` entry has no effect in the terminal.

With the sandbox on, Claude Code applies `sandbox.filesystem.denyRead`, `sandbox.filesystem.denyWrite`, and `sandbox.network.deniedDomains` as lists. It applies `sandbox.allowUnsandboxedCommands` and `sandbox.autoAllowBashIfSandboxed` when they are `false`.